The Endpoint Detection and Response (EDR) integration in Cowork is set up by admins through device management on macOS and Windows. Each time the Cowork virtual machine starts, Claude verifies the sensor package's signature from the organization's EDR vendor before installing it. Sensors run in detection mode: they report activity to the security team and don't block it. The integration works with supported EDR vendors, which are listed in the Help Center.